**Q:** First launch of Claude Code on a Claude for Government machine: `Unable to connect to Anthropic services`. No login screen at all. Cause?

**A:** At first start, before any sign-in screen, that message likely means `forceLoginMethod` and `forceLoginGatewayUrl` did not reach Claude Code from a system-level location. These are the two sign-in keys in the managed settings:

```json
"forceLoginMethod": "gateway",
"forceLoginGatewayUrl": "https://<claude-for-government-host>/gateway-api"
```

Check that the settings sit where the operating system expects them. The file locations are `/Library/Application Support/ClaudeCode/managed-settings.json` on macOS, `C:\Program Files\ClaudeCode\managed-settings.json` on Windows, and `/etc/claude-code/managed-settings.json` on Linux. A macOS configuration profile or machine-level Windows policy also works. Then start Claude Code again. Claude Code is in early access in Claude for Government.